A person may already have Markdown, such as notes or a README, and want it either as an editable .docx Word file or as an EPUB book to read on a Kobo, a Kindle or another e-reader. Those are the situations described for the component named markdown-to-word, which is included in Markdown to Word, the Claude marketplace plugin made by Pagespool.